**Zoom keeps answering my REST calls with "Invalid access token", and sometimes "does not contain scopes". I've pasted the token three times. What usually causes this?**

The rest-api skill in the partner-built Zoom plugin, part of Anthropic's knowledge-work-plugins repository, groups those two Zoom REST API errors together and names four common causes:

1. The OAuth app type is wrong for the use case.
2. The token comes from the wrong account or app.
3. The scopes were not granted or not activated.
4. The integration uses `me` incorrectly, given the rules for User OAuth versus Server-to-Server (S2S) OAuth.

To compare against these, the skill's checklist suggests first establishing the app type and listing the token's current scopes against the endpoint.